**The agent lost its environment variables after an upgrade**

Aiko passes one custom variable to her agent's subprocess. That worked on version 0.2.111 of the Claude Agent SDK for TypeScript, but after upgrading she finds that the other variables from her shell no longer reach the agent.

The behavior of `options.env` changed twice. Version 0.2.111 made it overlay the inherited `process.env`, so any listed variables were added on top of the existing ones. Version 0.2.113 reverted that in a breaking change, and `options.env` once again replaced `process.env` for the Claude Code CLI subprocess. Under replacement, an object holding one variable stands in for the whole inherited environment.

To add or override individual variables, Aiko spreads the parent environment first:

```ts
env: { ...process.env, MY_VAR: "x" }
```

Code written against the overlay behavior of 0.2.111 needs this change on 0.2.113.